Nothing caps the cost of a self-hosted Claude Managed Agents session that your code keeps reviving. Say your client has a handler that replies with a `user.message` every time a turn finishes with `tool_use_limit_reached_error`. Each of those messages lets the agent carry on, and the cycle can repeat with no upper bound on what the session spends. Before you turn on a handler like that, give the session the control that sets a bound: a session budget.